Real-time read and write access to a backlog, work items, and delivery data is what AI tools gain in OpenText delivery products after the product's Model Context Protocol (MCP) server is turned on. Enabling the server is the condition for that access, which lets a tool change the data as well as view it. The Claude marketplace lists this server under the name OpenText SDP and makes the claim in its description.